**Q: I just finished a runbook with the `/runbook` skill from Anthropic's Operations plugin. My instinct is to hand it to a colleague who has never done this task and see how they get on. Is that what the skill suggests?**

Yes, that matches its third tip, "Test the runbook". The skill, found in the anthropics/knowledge-work-plugins repository, advises having someone unfamiliar with the process follow the runbook. The second part of the advice is to act on the result: "Fix where they get stuck." So choose a tester who doesn't already know the process, note each place where they can't proceed, and revise the runbook at those points.